**Today I subscribed an endpoint to Anthropic's storage events. If a bucket was already broken last week, will I be told? And what about a two-hour blip overnight?**

You might hear about neither. With organization webhooks (beta, Claude API), a customer-owned storage bucket that failed before you added the events to an endpoint might never produce `external_storage.failed` for you. Its `status.healthy` field is `false`, though, so get the bucket with `GET /v1/organizations/external_storage/{external_storage_id}` (header `anthropic-beta: efs-2026-10-01`) to find out.

The blip is harder to see. When writes fail and start working again between two daily checks, you might miss both `external_storage.failed` and `external_storage.recovered`, and `status.healthy` stays unchanged. Watching for objects arriving while you send requests is how you cover that gap.